The independent review of a Claude Security plugin patch in Claude Code has three things to vouch for:

* The patch addresses its one finding.
* The patch introduces no new vulnerability.
* The patch leaves behavior otherwise unchanged.

All three are required. When the reviewing agent can't vouch for every one of them, the plugin delivers no patch for that finding and writes a short note explaining why.